`grant_type` set to `refresh_token` marks a request to `https://auth.claude.com/v1/oauth/token` as a token refresh for a customer in Claude Platform Linked billing (beta). No SDK covers `auth.claude.com`, so you send the POST over HTTP yourself, with a JSON body:

```json
{
  "grant_type": "refresh_token",
  "refresh_token": "<the customer's refresh token>",
  "client_id": "clid_01ABcDeFgHiJkLmNoPqRsTuV",
  "client_assertion_type": "urn:ietf:params:oauth:client-assertion-type:jwt-bearer",
  "client_assertion": "<JWT>"
}
```

The `client_id` shown is an example; use your app's own. The `client_assertion` is a JWT from your identity provider for the app's **Expected audience**.